The sf-data skill in the Cirra AI Salesforce Admin plugin is, in the words of its Claude marketplace listing, a "Salesforce data and SOQL expert." It executes SOQL queries supplied either in natural language or as raw SOQL, and it builds optimized queries with selectivity analysis. On the record side, the skill inserts, updates, upserts and deletes records and merges duplicate groups.